**I'm new to OAuth. Our Claude Platform OAuth callback sometimes comes back with `access_denied` and sometimes with `server_error`. I've been showing "you cancelled" for both. Is that right?**

No, they describe different situations. In Claude Platform OAuth, which is in beta, `access_denied` on your redirect URI covers two cases: the person turned the request down, or the person can't approve it. So "you cancelled" isn't always accurate even for that error.

`server_error` isn't about the person's decision. It means `auth.claude.com`, Anthropic's authorization server, failed while processing the request. The right response is a message asking the person to try again. Both errors arrive in the `error` query parameter, alongside `error_description`, `state`, and `iss`.